**When to contact Anthropic's support team about a declined card**

Anthropic's support team provides further assistance when a card payment for Claude is still declined after troubleshooting. The steps to try first are confirming a supported billing location, verifying the billing address against the bank's records, completing 3D Secure (3DS) authentication if the transaction requires it, using an accepted payment method, confirming sufficient funds, retrying the payment, and contacting the issuing bank.